An observation that falls short of the paging criteria in Anthropic's On-Call Kit is not paged. CLAUDE.md rule 3 sends it to `lessons.md`, where it waits for the morning sitrep, the daily situation report. The criteria it is measured against may include judgment clauses such as "not during a known deploy window", since plain English was chosen for them deliberately. Teams record them in a table whose columns are Signal, Page when, Sustain and Exempt when, found in the paging policy of the kit's ONCALL.md template.